**So I'm testing the Resumable Messages beta and just got my first `server_timeout`. Can I always resume from there, or do I need to check something first?**

Check first. In the Claude Messages API, `server_timeout` is returned only to requests that enable Resumable Messages (beta), when the API ends the request at or before its server timeout. Your next move depends on the `type` of the `stop_details.resumption` object. If the type is `available`, that same object contains a token, and you resume the turn with it. Any other type is the case where the response has no resumption token, which Resumable Messages troubleshooting covers. Either way, the response in hand is truncated and its `content` includes only complete blocks.